A museum kiosk tester lets Claude click through exhibit software on a high-resolution monitor and sends it shrunken screenshots. Every click lands too far up and to the left. The developer assumed the SDK would map positions onto the real screen. The beta computer toolset in the Claude Python and TypeScript SDKs does no such scaling. Every point Claude sends is a pixel position in the screenshots that the driver returns, the driver being the developer's subclass of `BetaAbstractComputerToolset20260801`. That covers each `coordinate`, each `start_coordinate`, and both corners of a `zoom` `region`. The SDK passes these values to the driver's tool methods unchanged.

The kiosk driver was using screenshot pixels as display pixels. Because its screenshots are smaller than the monitor, the driver itself has to convert Claude's points to display pixels before acting on them.